The advisor tool is a beta, server-side tool in the Claude API that puts two models to work on one request. One is the executor, a faster and lower-cost model. The other is the advisor, a higher-intelligence model that supplies strategic guidance while the executor is in the middle of generating. The tool's type identifier is `advisor_20260301`, and the advisor has to be at least as capable as the executor it assists.